A developer whose application is written in Go and needs to talk to Claude should first check the toolchain: version 1.25 or newer is required. With that in place, the library to add is Anthropic's Go SDK, which gives Go programs convenient access to the Claude API. Two design traits characterize it. Cancellation is driven by Go contexts, and configuration is supplied as functional options.